**`code_execution_tool_result`: outer ID, inner output**

`code_execution_tool_result` is how the Claude API reports a finished script in programmatic tool calling, the feature that lets Claude call your tools from code (code execution version `code_execution_20260120` or later). At the outer level, `tool_use_id` names the `server_tool_use` block that ran the code. One level down, a `code_execution_result` object holds `stdout`, `stderr`, `return_code` and `content`. Whatever the script printed is in `stdout`.

```json
{
  "type": "code_execution_tool_result",
  "tool_use_id": "srvtoolu_abc123",
  "content": {
    "type": "code_execution_result",
    "stdout": "Top 5 customers: [...]",
    "stderr": "",
    "return_code": 0,
    "content": []
  }
}
```